**I want my Managed Agents agent to run every night. My plan was a cron job running `terraform apply` on a session resource in the Anthropic provider. Reasonable?**

That plan depends on a resource that doesn't exist: sessions aren't resources in the Anthropic Terraform provider, so there is no session block to apply. To start sessions on a schedule, use a scheduled deployment.

For a session that you start yourself, Terraform supplies the inputs. Output the values that the session needs from your configuration, at least the agent's `id` and the `environment_id`, and pass them to the SDK's method for creating a session.